**What authorized a change to a Claude Code Security project?**

A person can be entitled to change a Claude Code Security scan project by owning it (`"owner"`), by being added individually (`"member"`), because it is shared with their organization (`"organization_share"`), or by administering the organization's security scanning (`"organization_admin"`). They can also hold an all-projects capability like "Manage all projects", which covers every project in their workspace (`"organization_capability"`). The Compliance API endpoint `GET /v1/compliance/activities` reports the route in the optional `access_via` field, which also allows `"unspecified"`. Expect no value on older events or where no project relationship applied.